A job board's PHP résumé-tips feature builds its Claude client with plain `new Client()`. Its server has workload identity federation variables and also a saved profile on disk. Which one wins depends on the SDK version.

Anthropic PHP SDK v1, for API version `2026-10-21`, uses the first of these that is set when no credential is passed: `ANTHROPIC_API_KEY`, `ANTHROPIC_AUTH_TOKEN`, the profile named by `ANTHROPIC_PROFILE`, the federation variables, and last the active profile on disk. The active profile is the one that the `active_config` file names, otherwise `default`. Earlier versions put the active profile ahead of the federation variables and used no profile without an `active_config` file. If none of the first three is set, this server now authenticates through federation.

The developer should also check `ANTHROPIC_PROFILE`. A missing or invalid profile was formerly skipped, and `new Client()` now throws `Anthropic\Core\Exceptions\AnthropicException` for it.